An operations engineer at a logistics company is running a bot inside a Docker container with no sound hardware. It should join a session with audio connected and unmuted and its camera off, and he asks what to fill in before joining. The Linux bot example in the Zoom plugin's Video SDK architecture guide (anthropics/knowledge-work-plugins) uses a `ZoomVideoSDKSessionContext`, the structure passed to `joinSession`. It sets the session name, the user name and a JWT token, then the audio and video options. For headless operation it also sets `virtualAudioSpeaker`, a virtual device that receives audio, before the join call.

```cpp
ZoomVideoSDKSessionContext ctx;
ctx.sessionName = "my-session";
ctx.userName = "Linux Bot";
ctx.token = "jwt-token";
ctx.audioOption.connect = true;
ctx.audioOption.mute = false;
ctx.videoOption.localVideoOn = false;

// For headless
ctx.virtualAudioSpeaker = new VirtualSpeaker();

IZoomVideoSDKSession* session = sdk->joinSession(ctx);
```